Imagine that risk detection in self-hosted Claude Managed Agents flags a session and an administrator reads it and judges it harmless. The administrator can remove the flag for all workspace members, which also keeps the session out of emails and out of the count for automatically pausing the agent. There's no way to reverse this step, although a later review may flag the same session again. The action is named **Dismiss session**.